**Async tools and the `running` status**

Async tools can keep a Claude Managed Agents session (beta) in the `running` status even while the agent only waits. This affects agent configuration updates, which require an `idle` session. Interrupting the session with a `user.interrupt` event in order to update the agent has a cost in this situation: it ends the work that the agent is waiting for.